**I assumed I could put the string `"Bash(npm test)"` straight into the rules list my Claude Code hook returns. Is that the right format?**

Permission update entries, the items a `PermissionRequest` hook returns in `updatedPermissions`, expect each rule in their `rules` array to be an object. The tool name goes in `toolName`, and the specifier, the part in parentheses, goes in `ruleContent`. So `Bash(npm test)` is written as:

```json
{ "toolName": "Bash", "ruleContent": "npm test" }
```

A rule that covers the entire tool has no `ruleContent`. `Bash` and `Bash(*)` both match the whole tool, which is why they translate to the same object:

```json
{ "toolName": "Bash" }
```